`client.beta.messages.thread` creates a message thread, a beta feature of the Anthropic Ruby SDK. A thread keeps the conversation on the server, so each request sends only the new messages instead of the whole history. The method takes what `client.beta.messages.create` takes, and calling it sends nothing: no request goes out until the first turn.

```ruby
thread = client.beta.messages.thread(
  model: "claude-sonnet-5-6",
  max_tokens: 1024
)
# Nothing has been sent yet
```